Five npm workspaces make up the monorepo that a coding agent has to produce in `generated-app/`. The API contract in `shared` comes first, as Phase 1. The CDK stack in `infrastructure` is Phase 2a and the Lambda handlers in `backend` are Phase 2b, after which the React/Vite app in `frontend` is Phase 3 and the end-to-end tests in `e2e` are Phase 4. This layout is prescribed for Canopy, a JIRA-like project management app, by `prompts/canopy/BUILD_PLAN.md` in riv2025-long-horizon-coding-agent-demo, the archived Anthropic repository made for a demo at AWS re:Invent 2025.